**New here. When the review-issue command in claude-cookbooks runs on a GitHub issue, what does it go through from start to finish?**

The command, defined in `.claude/commands/review-issue.md` in anthropics/claude-cookbooks, lays out eight steps for Claude:

1. Gather issue context.
2. Classify the issue.
3. Check for related context.
4. Draft a response.
5. Suggest labels.
6. Present the review.
7. Get user approval.
8. Take action, if approved.

The first six steps produce findings and a draft reply for the person running the command. Posting a comment, adding labels or closing the issue comes in step eight, and that step depends on the approval gathered in step seven.